Who may question Zoom AI Companion during a meeting is a setting in the Zoom Meeting SDK for Windows. Letting everyone ask about discussions since the AI started corresponds to `MeetingAICompanionQuerySettingOptions_WhenQueryStarted`. Letting participants ask about discussions since they joined corresponds to `MeetingAICompanionQuerySettingOptions_WhenParticipantsJoin`. Restricting questions to the host corresponds to `MeetingAICompanionQuerySettingOptions_OnlyHost`. These three are among the values of `MeetingAICompanionQuerySettingOptions`, and the partner-built Zoom plugin's example learns of a change through this callback:

```cpp
void onQuerySettingChanged(MeetingAICompanionQuerySettingOptions eSetting) override {
    // Query settings changed
}
```